Family-history research sessions in a genealogy assistant run for hundreds of turns. Late in such sessions, the log line that should explain a missed prompt cache reads `unavailable`, and the developer wonders whether those calls failed.

They did not. In cache diagnostics on the Claude API, `cache_miss_reason.type` of `unavailable` means diagnostic information could not be given for this request, which was still processed normally. One case is a very long conversation where the divergence lies beyond the comparison horizon, the limit of how far the comparison reaches. Another is a change in a prompt-affecting parameter such as `thinking` or `tool_choice` while `model`, `system` and `tools` match.

The assistant can show the reply as usual, with no retry. The developer should check that those parameters stay constant, and if `unavailable` persists, apply the manual troubleshooting checks for prompt caching.